**What does "bound to a different conversation" even mean? I only have one conversation.**

The full error, `The block is bound to a different conversation`, comes from preserved thinking in the Claude API. On models that have it, such as Claude Fable 5.1 or Claude Opus 5.6, a thinking block (Claude's reasoning from an earlier turn) is tied to the `system` prompt, the `tools` and the messages that came before it. To you it's one chat, but if any of that earlier content differs from what the block was tied to, the block no longer matches. Compare the failing request with the previous one and find what your code altered. Then return assistant turns exactly as the API gave them to you, and only add to the conversation.